**When Files and Skills left beta in the Java SDK**

General availability of the Files and Skills APIs reached Java developers on 2026-08-19. The computer use toolset and the browser use toolset arrived in that same release of the Anthropic Java SDK. A Java project that wants either toolset, or the generally available Files and Skills APIs, finds them introduced in version 2.56.0.